The New Relic connector is an integration listed in the Claude marketplace that links Claude to a user's New Relic account. Its listing sums up the job in three parts: query observability data, triage incidents and analyze telemetry, all from inside Claude. Once the connector is added, a user can investigate production systems by asking questions in plain English, and the work draws on that user's live observability data in New Relic.